Nadia, a product manager, connected her team's issue tracker to Claude Code. The connection showed as working, yet no tools from the tracker appeared, and Claude couldn't look up a ticket. She removed the server and added it again, assuming she had mistyped something.

The tracker is attached as an MCP server, a program that offers tools to Claude through the open MCP standard, and the place to check on it is the `/mcp` command. A server can be connected and still require a sign-in before it lists its tools. Claude Code 2.1.359 (January 5, 2027) improved `/mcp` to say when a connected server is in that state. When a connected server shows no tools, Nadia can run `/mcp` first. If it reports that a sign-in is needed, signing in is the missing step.